A retail analytics product lets Claude run code against sales data. The developer wants variables and loaded tables to stay around between steps of an analysis, and also plans to adopt programmatic tool calling later.

One version of the code execution tool addresses both goals. `code_execution_20260120` adds REPL state persistence, meaning the state of the interactive interpreter is kept. It is also the minimum version for programmatic tool calling, so an earlier version cannot be used for that feature.

Adopting it means setting the tool's `type`:

```json
{"type": "code_execution_20260120"}
```

The snippet shows only the field that selects the version. No beta header is required. The model has to be a supported one: Claude Fable 5, Claude Mythos 5, Claude Opus 4.5 and newer, or Claude Sonnet 4.5 and newer.